Amara manages product work for an AI desktop app. Her team shipped an approval screen for installing local tools, and she suspects some users will click through it without reading. Her app is a Model Context Protocol (MCP) client offering one-click local MCP server installation, which SEP-1024 covers. That Final proposal, created 2025-07-22, accepts that risks persist after a consent dialog is added and gives three ways of mitigating them: clear warning language in the dialog, recommended extra security layers such as sandboxing and signatures, and ongoing security research and community awareness. Amara can plan around those three, starting with warning text that plainly says the operation may be dangerous. Since SEP-1024 is a historical record that excludes later protocol changes, her team should verify requirements against the current MCP specification and its changelog.